**When to ask an administrator about a hook missing over SSH**

Who fixes a hook that doesn't run in a Claude Desktop SSH session depends on where its plugin came from. If your organization supplied the plugin, the request goes to your organization's administrator, who can define the hook on the remote machine. The hook may be missing because the plugin copy that Desktop placed on that machine left it out. Make the same request for any hook that your organization relies on to block actions.